**While reading the Claude API's beta reference for RBAC Roles I ran into something called `BetaRBACRoleSource`. What kind of type is that, and what can it be?**

`BetaRBACRoleSource` is a union type, meaning that a value of it takes one of several alternative types. It has two alternatives: `BetaRBACRoleSourceBuiltIn` and `BetaRBACRoleSourceCustom`. The Claude API's beta RBAC Roles reference lists it under the heading "Beta RBAC Role Source" and defines it this way:

```
BetaRBACRoleSource = BetaRBACRoleSourceBuiltIn or BetaRBACRoleSourceCustom
```

Code that handles a `BetaRBACRoleSource` therefore has two cases to cover, the built-in variant and the custom variant. The definition names no third member.